**Q: Am I right that the Zoom Team Chat chatbot example's server is a small Express app that defaults to port 4000?**

That's correct. The `server.js` file in the Zoom plugin's Team Chat chatbot example loads environment variables with `require('dotenv').config()`, creates an Express app, and adds middleware for JSON and URL-encoded bodies. It defines two routes. `GET /` returns the status message "Zoom Team Chat Bot is running!", and `POST /webhook` goes to `handleWebhook` from `routes/webhook.js`. The port comes from the `PORT` environment variable, with 4000 as the fallback.

```javascript
require('dotenv').config();
const express = require('express');
const { handleWebhook } = require('./routes/webhook');

const app = express();
const PORT = process.env.PORT || 4000;

app.use(express.json());
app.use(express.urlencoded({ extended: true }));

app.post('/webhook', handleWebhook);
```